**How long open calls get when a Claude Enterprise tunnel client stops**

Up to 60 seconds is the time that open calls have to finish when the tunnel client of a Claude Enterprise MCP tunnel is stopping. New requests are not taken by that client in the meantime. This window matters whenever an operator has edited values or config files and needs a live tunnel stack to pick them up with the fewest interrupted calls. The rollout that does this is called applying a change.